**Beginner here. My Python agent with thinking handles one question nicely. Does a second one need different request options so that Claude remembers?**

No new options are needed. Put the next question on the end of the `messages` list you used for the first:

```python
messages.append({"role": "user", "content": question})
```

Then run the same tool loop with the same settings on the Claude API. The list already holds the earlier responses with their thinking blocks and the tool results you returned, provided you appended each response whole.

A side benefit is fewer lookups. In Anthropic's inventory example on `claude-opus-5-6`, the illustrative second turn doesn't fetch the supplier record again, because that result is already in the history.